# Questions and answers: false statements that Claude for Manufacturing guards against

**What problem prompted `command-center.md`?**
Skills in the Claude for Manufacturing plugin were each describing the page a run feeds, its command-center page, in their own words. Phrases included "updates open corrective actions," "updates the maintenance panel" and "attaches the NCR and the 8D." Read literally, these are writes into an external system.

**Why was that a contradiction?**
The plugin's binding rule in `artifact-style.md` forbids any skill from assuming it can post a message or write a file back into Microsoft 365. M365 is read-only by default, an admin must opt in to write access, and Teams has no write path at all.

**Which statement prevails?**
The read-only rule, because it is a constraint of the platform and not a preference.

**What does "attaches the NCR" mean, then?**
It means a reference. The page includes the identifier of the NCR (the nonconformance write-up) and enough of it to be useful, so a reader can go and find the full record. No upload takes place.

**Does the same honesty apply to lookups?**
Yes. A skill reports what was checked according to the call that checked it. When the call was a registry search, the skill says "I searched the public MCP registry". It does not say "I checked your connector directory" or "three connectors are installed on this account" unless the account's own listing was queried in that run.

**Why does that wording matter?**
Reporting a search of one place as a check of another is a false statement about the user's own systems, and it is the kind of statement that users act on.